The question, the progress updates and the final answer all stay together in one Slack thread when you ask Claude Tag to find something. To start, go to the channel in which the question was raised and send a message that mentions `@Claude`. From there Claude looks in connected docs or channel history, reports on its progress in the thread, and delivers the result there too.